**`claude-ssh-askpass`, the Claude Desktop sign-in helper**

`claude-ssh-askpass` is a helper program inside Claude Desktop. With Claude Desktop 4.16336.0 or later on macOS and Linux, `ssh` shows its prompts through it during SSH remote sessions. An organization with an application allowlist must let both Claude Desktop and `ssh` start the helper. On macOS, the path to allow is:

```
Claude.app/Contents/Helpers/claude-ssh-askpass
```

On Linux, allow `claude-ssh-askpass` in the `resources` folder of the app's installation.